**Q: We send Claude Code's OpenTelemetry events to our own backend. Some plugins show up by name and others don't. What decides that?**

The marketplace tier decides it. A plugin comes from a marketplace, the catalog Claude Code fetches it from, and marketplaces fall into three tiers: official, community and third-party. When your organization exports Claude Code's OpenTelemetry events to its own backend, that tier determines which plugin names appear in the records.

By default, official-tier names come through as they are. For community and third-party plugins, the plugin loaded event reports `third-party` in place of the name, and the plugin installed event omits the name fields. Setting `OTEL_LOG_TOOL_DETAILS=1` lifts both behaviors.